**Claude Code keeps re-exploring the project**

You may notice that each time you open Claude Code, it looks through the codebase from scratch, figures out the needed dependencies once more and rediscovers which features already exist. Occasionally it assumes things, and steering it becomes harder as a result. This is how Claude Code behaves in a project that has no CLAUDE.md, the Markdown file in the project root that supplies persistent memory.